**Lumin: A Document Workflow Extension for Claude**

Lumin is an extension that appears in the plugins section of the Claude marketplace under the tagline "Smarter Workflows for Files and Signatures." Its listing addresses developers and says that the extension helps them build smarter, more automated document workflows.

The extension's capabilities fall into five areas. It gives access to user profiles, and it allows browsing of workspaces. It manages signature requests from start to finish, which the listing defines as sending a request, retrieving it or canceling it. It uploads documents on demand. It also converts Markdown into PDF files.

The last two areas concern documents themselves, and each corresponds to one tool, meaning a named operation that the extension exposes. The tool `upload_file_to_lumin` places a document in Lumin. The tool `lumin_markdown2pdf` takes Markdown and turns it into a PDF. Lumin's listing describes this conversion as producing high-quality PDFs in seconds, and both the quality and the speed are the listing's own claims.

The tagline names two subjects, files and signatures, and the capabilities follow that division. Uploading and Markdown conversion cover files, while sending, retrieving and canceling requests cover signatures. Profile access and workspace browsing supply information about the user and the user's workspaces in Lumin. The marketplace page for Lumin carries an "Add to Claude" link.